**Is the prompt clear, and is it complete?**

A clear agent prompt lets another developer see what the agent does, has steps that are clear and actionable, leaves no ambiguity in the output format and sets standards that can be measured. A complete one is enough by itself for the agent to cope with six situations: ordinary tasks, the listed edge cases, errors, unclear requirements, large or complex inputs, and empty or missing inputs. The plugin-dev plugin for Claude Code presents these as Test Clarity and Test Completeness in `system-prompt-design.md`.